A C# radio-station app rings a chime in the studio whenever its Claude Managed Agents research agent posts a message. With C# SDK v12 the trigger looked like this:

```csharp
if (message.Type.Value() == BetaManagedAgentsAgentMessageEventType.AgentMessage) { }
```

After the move to v13 (API version `2026-10-21`), the enum on the right no longer exists. A required property with only one possible value is now a `JsonElement`, so the developer reads its string and compares that:

```csharp
if (message.Type.GetString() == "agent.message") { }
```

Elsewhere the app has to work out which variant a union (a type that holds one of several classes) contains. That code can stay as it is. The union methods `TryPick*`, `Switch`, and `Match` do not change in v13, and they are still the way to tell variants apart.